**Seeing or rotating a tunnel's token in TypeScript**

Two operations in the beta Tunnels resource deal with a tunnel's token, and both are POST requests that produce a `BetaTunnelToken`. Rotation goes to /v1/tunnels/{tunnel_id}/rotate_token, and revealing goes to /v1/tunnels/{tunnel_id}/reveal_token, so even viewing the token uses POST. The Anthropic TypeScript SDK spells the method names in camelCase on `client.beta.tunnels`: `rotateToken` and `revealToken`.

```ts
// POST /v1/tunnels/{tunnel_id}/rotate_token
client.beta.tunnels.rotateToken(tunnelID, { ...params })
// POST /v1/tunnels/{tunnel_id}/reveal_token
client.beta.tunnels.revealToken(tunnelID, { ...params })
```